The separate chat and Cowork experience in Claude isn't planned to get new features, with new model launches as the one exception. Anthropic plans new features only for the unified Claude experience, which merges the two. For that reason, Anthropic recommends that a Team organization with Chat and Cowork unified turned off turn it on before February 1, 2027.